Priya, a platform engineer, lists her organization's Workspaces with the Anthropic Terraform provider and wants to see each one's review and storage settings, but they never show up. The provider's `anthropic_beta_workspaces` data source puts them in the read-only `inference_data_privacy` attribute of each entry in `items`, and Terraform reads that attribute only if `efs-2026-10-01` is in `betas`, the list of values sent in the `anthropic-beta` header.

```hcl
data "anthropic_beta_workspaces" "all" {
  betas = ["efs-2026-10-01"]
}
```

With that value set, she gets three nested read-only attributes: `human_review`, `safeguards_storage` and `transcripts_storage`. The attribute includes `safeguards_storage` even without External Storage enabled, while each of the other two has a value only if its feature is enabled. The provider is in public beta, so breaking changes may require configuration updates.